**Q: I'm just getting started with Managed Agents on the Claude platform. What do I call to start a new session, and how can I see the ones I already have?**

Both operations use the same path in the beta Sessions API, `/v1/sessions`, and the HTTP method decides which one runs. A `POST` to that path is Create Session, which makes a new session. A `GET` to the same path is List Sessions.

```
POST /v1/sessions    Create Session
GET  /v1/sessions    List Sessions
```

Neither call has a session ID in its URL. Operations on one particular session use a longer path, `/v1/sessions/{session_id}`, which adds the ID of the session you want to act on.